**Running a script ahead of each Bash call in Claude Code**

Suppose a script named `filter-test-output.sh`, which trims test output and depends on `jq`, should run whenever Claude Code is about to use its Bash tool. Install `jq`, create the folder, save the script in it, and mark the file executable:

```bash
mkdir -p ~/.claude/hooks
chmod +x ~/.claude/hooks/filter-test-output.sh
```

Then register it in settings.json. The event that fires ahead of the tool call is `PreToolUse`, and the `Bash` matcher selects the tool:

```json
{"hooks": {"PreToolUse": [{"matcher": "Bash", "hooks": [{"type": "command", "command": "~/.claude/hooks/filter-test-output.sh"}]}]}}
```